# How to block Claude Desktop's own tools in Code tab sessions

Claude Desktop adds its own tools to sessions in the Code tab, which is where Claude Code runs inside the app. These tools come from MCP servers, and an administrator removes them with permission deny rules in managed settings. The keys `allowedMcpServers` and `deniedMcpServers` can't block them.

**1. Write the rules.** This block denies the servers by the names that Claude Desktop gives them:

```json
{
  "permissions": {
    "deny": [
      "mcp__ccd_*", "mcp__terminal", "mcp__scheduled-tasks",
      "mcp__Claude_Browser", "mcp__computer-use", "mcp__claude-in-chrome",
      "mcp__Claude_Code_iOS_Simulator", "mcp__mcp-registry", "mcp__visualize"
    ]
  }
}
```

**2. Put them in the managed settings that reach the session.** The location depends on where Claude runs. For an SSH session, the rules belong in the managed settings that apply on the remote machine. For a WSL session, extend your managed settings to WSL.

**3. Handle machines that have no managed settings yet.** Claude Desktop passes policies to Claude Code. On a machine that is receiving managed settings for the first time, also set `parentSettingsBehavior` to `"merge"`, so that Claude Code keeps applying those policies.

**4. Tell terminal users about the side effect.** The Claude Code terminal CLI has built-in servers named `computer-use` and `claude-in-chrome`. When the CLI reads the same settings, the rules above take those two servers away from Claude in the terminal as well.